**Reading the square root: how cases and reps set an eval's noise floor**

Any eval that compares two prompts or configurations of a Claude API application has a noise floor, a margin below which a score difference cannot be told apart from chance. It is defined as the half-width of the 95% confidence interval on the paired difference in the target metric. The calculation uses the current number of cases, n, and the current number of repetitions per case (reps), R. Its input is the baseline run at the rep count that run really had, not a count planned for later.

For a pass-rate metric, `1/sqrt(n·R)` gives a rough estimate. With 25 cases and 2 reps, the product is 50 and the floor is about ±14 points. With 100 cases and 2 reps, the product is 200 and the floor is about ±7. The square root explains the exchange rate: four times the cases buys half the noise.

Both n and R sit under the same root, so they act as two knobs on one dial. That is why the two counts belong in a single budget, settled when the set is sized and not afterwards. Extra reps are the cheapest purchase, and a paired design makes them go further. Extra cases are the next step up in cost.

The floor means little until it has company. Place it beside the headroom, which is the ceiling minus the baseline, and beside the smallest improvement that the eval's owner would actually ship on. If the floor is larger than either one, the eval cannot resolve the effect. An owner who would ship on a 10-point gain is not served by the ±14 design, while the ±7 design passes that comparison and then only needs at least 7 points of headroom.